A computer science student, Kofi, lowered Claude Code's `cleanupPeriodDays` setting to 7 because his laptop is short on space. Two weeks later he browsed `~/.claude` and found two files that had survived. He wondered whether the cleanup was broken.

Both files are ones that the retention sweep, Claude Code's age-based cleanup of session data, doesn't remove. Claude Code keeps them until you delete them:

* `~/.claude/stats-cache.json` holds the aggregated token and cost counts shown by the `/usage` command.
* `~/.claude/cache/changelog.md` is a cached copy of the Claude Code changelog, shown by `/release-notes` and refreshed in the background.

Their presence says nothing about the sweep's health, and lowering `cleanupPeriodDays` further won't affect them. To see what they feed, Kofi can run `/usage` for his counts and `/release-notes` for the changelog.